# Two sample report specs compared: uploaded file and cross-source

The report-builder skill in Anthropic's Small Business plugin defines each report as a report spec, which lists the report's timing, metrics, data sources and notes. Two of the skill's sample specs sit at opposite ends: one uses no connectors, and the other combines two.

| | Monthly product profitability | Monthly pipeline conversion |
|---|---|---|
| Data comes from | Uploaded monthly sales export (CSV) | HubSpot and QuickBooks |
| Period | Prior calendar month | Prior calendar month |
| Comparison | Prior month | Prior month |
| Grouping | Product | Deal stage |
| A ratio it reports | Gross margin = (revenue - COGS) / revenue | Win rate = deals won / deals resolved |

**The uploaded-file spec** has exactly the same shape as a spec built on connectors. According to the skill's reference, nothing about such a report is degraded except where the data itself is missing. The sample shows one such gap. Gross margin depends on COGS (cost of goods sold), so the export must contain a COGS column. Without that column, the report gives revenue and units only and says that margin is unavailable.

**The cross-source spec** has to decide which system supplies which number. Win rate comes from HubSpot, the CRM (customer relationship management system), and so does weighted pipeline, defined as the sum of deal value times stage probability. Revenue realized, meaning invoices paid in the period, is deliberately taken from the books in QuickBooks and not from the CRM. The sample's Notes field gives the reasoning: "CRM deal values are forecasts; invoices are facts."